"How the Claude Code team does code review," the webinar Anthropic scheduled for November 18, 2026, lists among its announced topics how to verify work before a pull request exists. Two methods are named for that stage. One is checks that Claude can run. The other is a fresh-context review of the diff, the diff being the set of lines a change adds or removes.